The general Anthropic SDK package is what Python, Ruby and PHP projects install for Claude in Microsoft Foundry. None of the three adds a separate Foundry package. The package is called `anthropic` in Python and Ruby and `anthropic-ai/sdk` in PHP, where the Composer command brings in Guzzle 7 as well.

```bash
# Python
pip install -U "anthropic"

# Ruby
bundle add anthropic

# PHP
composer require "anthropic-ai/sdk" "guzzlehttp/guzzle:^7"
```